**What the Claude API reports about each organization member**

The moment a person joined an organization is available as an RFC 3339 datetime string such as `2024-10-30T23:58:27.427722Z`, stored in `added_at`. Alongside it sit the person's `name`, their `email`, their organization `role` and an `id` of the form shown by `user_01WxYzAbCdEfGhJkMnPqRsTu`. A sixth field, `type`, never varies and reads `"user"`. These six fields form the `OrganizationUser` object, which the List Users endpoint (`GET /v1/organizations/users`) returns for each member.